An operations engineer at a logistics company runs a Claude agent, built with the Python Agent SDK, that tidies up log folders. When the agent asks to run a shell command, she wants her code to refuse and record a reason.

Her `can_use_tool` callback, which replaces the interactive permission prompt, should return `PermissionResultDeny`. This dataclass has three fields: `behavior` must be `"deny"` and already defaults to it, `message` explains the denial (default `""`), and `interrupt` says whether to interrupt the current execution (default `False`).

```python
async def can_use_tool(tool_name, input_data, context):
    if tool_name == "Bash":
        return PermissionResultDeny(
            message="Shell commands are not allowed in this job",
            interrupt=True,
        )
    return PermissionResultAllow()
```

Calls already approved by an `allowed_tools` entry, a settings allow rule or the permission mode never reach this callback. Checking those calls takes a `PreToolUse` hook.